**Q: New here. How do I get Claude for Word on my own machine? I went looking for a marketplace listing with that exact name.**

The listing has a different name. Claude for Word is installed from the "Claude for Microsoft 365" listing on Microsoft AppSource. To set it up for yourself:

1. Open the listing at https://marketplace.microsoft.com/en-us/product/office/WA200010725?tab=Overview.
2. Select "Get it now" to install the add-in.
3. Open Word, activate the add-in, and sign in with your Claude account.

The add-in is generally available to Pro, Max, Team, and Enterprise plans. On a Mac it needs macOS 13.3 or later, and on Windows it needs Word with a Microsoft 365 subscription.